# Troubleshooting: the workshop SRE agent hedges instead of recommending an action

**Applies to:** the SRE / Incident Response Agent breakout in Anthropic's `agent-sdk-workshop` repository.

**Symptom.** Asked to investigate the checkout incident, the agent avoids a conclusion and says the cause "could be many things."

**Why this is a problem.** In the scenario, the checkout service is alerting on error rate, a deploy shipped 20 minutes earlier, and one runbook (a written response procedure) fits the situation exactly. The agent is supposed to join these facts and tell the human on-call what to do. The incident was built to be solvable, and the intended route is deploy → error spike → runbook RB-001 → rollback recommendation. Whether the agent finds that route and commits to it is the test of your system prompt, so the system prompt is the place to experiment.

**Changes to try.**

To force timeline-first reasoning, add:

```text
Always establish a timeline before hypothesizing. What happened, in what order?
```

To bias the agent toward deploys as a cause, add:

```text
When in doubt, suspect the most recent deploy.
```

To get calibrated confidence, add:

```text
State confidence as high/medium/low and say what evidence would change your mind.
```

The third line asks the agent to attach a confidence level to its hypothesis and to name the evidence that would overturn it.

**How to check.** These lines are experiments, not guaranteed fixes. Run the investigation again after a change and see whether the answer reaches RB-001 and recommends a rollback.